# Questions and Answers: The Zoom Team Chat Skill

**What is it, and where does it live?**
`build-zoom-team-chat-app` is a reference skill for Zoom Team Chat inside the partner-built Zoom plugin, which is kept in the anthropics/knowledge-work-plugins repository on GitHub.

**How does a newcomer get started?**
There are two quick-start paths. Path 1 uses the Team Chat API to send messages as a user account. Path 2 uses the Chatbot API to build interactive chatbots with rich messages.

**What does the user-level path involve?**
It takes four steps. First, confirm that the Team Chat API is the right choice; second, get credentials through environment setup; third, implement OAuth authentication; and fourth, send a first message. The skill's Team Chat API call for posting to a channel looks like this:

```javascript
// Team Chat API
await fetch('https://api.zoom.us/v2/chat/users/me/messages', {
  method: 'POST',
  headers: { 'Authorization': `Bearer ${token}` },
  body: JSON.stringify({
    message: 'Hello!',
    to_channel: 'CHANNEL_ID'
  })
});
```

**What lies beyond the basics?**
Four advanced integration examples are indexed. One integrates an LLM (large language model), described as Claude/GPT. Another builds scheduled alerts from cron plus incoming webhooks. A third adds a database to store conversation state, and the last covers multi-step workflows for complex user interactions.

**How does an LLM fit into a Zoom chatbot?**
The skill describes the pattern as User Input → Chatbot receives → Call LLM → Send response. The chatbot takes in what the user typed, calls the LLM, and sends a response back.